Under the compact-2026-09-04 beta of the Claude API Messages endpoint, an application may need tool additions or removals that a summary did not preserve. The fix is to send those changes in a `role: "system"` message placed after the `compaction` block; otherwise the request's `tools` are what apply past the summary. This situation can arise when the server did not record the changes or the summarized messages contained no tool block. The sign is a missing `tool_changes` field, which is omitted instead of being set to `[]`.